**Puzzle-maker refreshes that the API turns away**

Editors of a crossword app take ten minutes to review each grid. The app's requests set `thinking.type: "enabled"`, and every empty background replay meant to keep the session cheap is rejected, although normal turns succeed.

The replay is a keep-alive request for Claude's 5-minute prompt cache, sent with `max_tokens: 0`. The Claude API rejects such a request when it sets any of these:

- `thinking.type: "enabled"` (the default adaptive thinking on Claude Fable 5.1 and Claude Fable 5.2 is fine)
- structured outputs
- a forced tool choice

On those workloads, use the 1-hour cache duration instead, chosen when the conversation starts.

One more case is rejected: a request carrying the top-level `compaction` parameter. A compaction-on-demand request therefore cannot be re-sent as a keep-alive request.